**When uploading or creating yields only skills in Claude Desktop**

A Claude for Government user might try to upload or create a plugin in Claude Desktop and find that only skills can be added. This follows from a particular pair of administrator choices: creating skills is allowed, while adding one's own plugins is not. Under those settings, skills are the only thing produced by the upload and create entries found beneath **Add** on the **Plugins** page.